Claude Duet runs on your existing Claude account. It follows the settings on that account, and it uses the usage limits of your plan. The memory, skills, and connectors that you have already set up in Claude are in place from the first message you send. Claude Duet is a research preview, reached through an invitation, for Pro, Max, and Ultra plans in the US, India, Indonesia, Brazil, and Japan.